User activity records for an organization come from the endpoint GET `/v1/organizations/analytics/users`. A developer working with the Anthropic Go SDK receives them as `anthropic.AnalyticsUserActivity` values held in a `*pagination.PageCursor` page. Making the request takes a context and a value of type `anthropic.OrganizationAnalyticsUserListParams`, both passed to the method `client.Organization.Analytics.Users.List`.

```go
// client is the SDK client, ctx is a context.Context
var query anthropic.OrganizationAnalyticsUserListParams
page, err := client.Organization.Analytics.Users.List(ctx, query)
// page is a *pagination.PageCursor[anthropic.AnalyticsUserActivity]
```